**Will retention on Code sessions delete my repository files?**

When automatic deletion in Claude Desktop on third-party (3P) removes an idle Code session under `codeSessionRetentionDays`, it deletes the session and its conversation and removes the session's Git worktree. The worktree is spared in some cases, such as when it has uncommitted changes or the session is pinned. Other files in a working folder that you chose stay.

Version 20.3155.0 or later adds two behaviors. The app deletes the addresses visited in the built-in browser that are older than the period. It also keeps an idle session, even past the period, while a session forked or started from it is in use or hasn't itself been idle for the period.